Whenever Claude Code starts work in a separate git worktree for Omar, the app there fails to launch because the environment file is missing. He has been copying `.env` across by hand each time.

The cause is that worktrees are fresh checkouts, so untracked files like `.env` are absent by default. Claude Code's `.worktreeinclude` file fixes this: it lists gitignored files to copy from the main repository into each new worktree, using `.gitignore` syntax. Omar's version needs one line:

```
.env
```

Two conditions must both hold for a file to be copied. It has to match a pattern in `.worktreeinclude`, and it also has to be gitignored. If Omar listed a scratch file that git doesn't ignore, it would not be copied, even though the pattern matches.